**What exactly is Code Simplifier? I saw the name on claude.com.**

Code Simplifier is a plugin listed in the Claude plugin marketplace on claude.com. Its listing describes it as an autonomous agent, meaning it carries out its work without step-by-step direction. That work is simplifying and refining code with three goals in mind: clarity, consistency and maintainability. One condition applies to everything it changes: according to the listing, all original functionality and behavior are preserved. The code should therefore do the same thing after the agent's edits as it did before, only written in a form that is clearer and easier to maintain.